Interleaving is the Claude Platform term for thinking between tool calls, and under the deprecated extended thinking setting it requires the `interleaved-thinking-2025-05-14` beta. With that beta, six models interleave: Claude Opus 4.5, Claude Haiku 4.5, Claude Sonnet 4.5, Claude Opus 4.1, Claude Opus 4, and Claude Sonnet 4. Claude Sonnet 4.6 interleaves with the beta as well, though that use is deprecated and adaptive thinking is the option to choose there.